`ListUnfinishedMultipartUploads` is a statement in `anthropic-maintenance`, the maintenance role's policy in the Enterprise Frontier Safeguards (EFS) Terraform file for a customer-held Amazon S3 bucket. It grants `s3:ListBucketMultipartUploads`, a call Anthropic did not make when the file was written, so that later use requires no update. The rest of the policy lets the role read, write and soft-delete under `slab/`, `media/`, `slab-manifest/` and their `safeguards-data/` counterparts, using `s3:DeleteObject` and never `s3:DeleteObjectVersion`. It can also read inventory reports and bucket configuration, and use `kms:GenerateDataKey` and `kms:Decrypt` only through S3.